**The `scripts/` directory of claude-agent-sdk-python**

`scripts/` holds all release-related scripts of the Claude Agent SDK for Python:

| Script | Purpose |
|---|---|
| `update_version.py` | Updates the SDK version in `pyproject.toml` and `_version.py` |
| `update_cli_version.py` | Updates the CLI version in `_cli_version.py` |
| `build_wheel.py` | Downloads the CLI binary, builds the wheel, and retags it with platform-specific tags |
| `download_cli.py` | Downloads the Claude Code CLI binary for the current platform |